**Two bookmarks for the handover note**

Before going on leave, the lead developer of a veterinary appointment-reminder service writes a handover note. The service calls the Claude API, and the clinic group's staff also use claude.ai under Claude Enterprise. Her draft says only "log in to Claude settings," which would leave her stand-in guessing.

The note needs two addresses, because each kind of Claude organization is managed in its own place:

- The Claude Console organization, used for building with the Claude API, is managed in the Claude Console at `https://platform.claude.com/settings/organization`.
- The Claude Enterprise organization, used for Claude apps, is set up and managed from Organization settings in claude.ai at `https://claude.ai/admin-settings`.

Her stand-in opens the first address for anything about the reminder service's organization and the second for anything about the staff's organization.